**Why the formula injection defense is "not optional"**

The formula injection defense of the entity-compliance skill, in the corporate-legal plugin of Anthropic's claude-for-legal repository, is the rule that Claude neutralize formula-like text before writing spreadsheet or CSV cells. The skill calls it "not optional". Its stated reason: "A spreadsheet your user opens in Excel that triggers a macro or exfiltrates data via DDE is a supply-chain attack on your user."